Data handling terms for strict tool use, the Claude Platform feature set with `strict: true` on a tool, list `/v1/messages` as the applicable endpoint. Two eligibilities apply there, each with a condition. Zero data retention eligibility is qualified, since restrictions apply to Covered Models. HIPAA eligibility requires that protected health information (PHI) not be included in JSON schema definitions.